**Echoed user events on the Claude Managed Agents stream**

The Claude Managed Agents event stream, `GET /v1/sessions/{id}/events/stream`, echoes back events that the user side sent: `user.message`, `user.interrupt`, `user.tool_confirmation`, `user.tool_result`, `user.custom_tool_result` and `user.define_outcome`. There are two exceptions. A `user.interrupt` sent while the session is paused at its budget is accepted and ignored, and it never appears. A `user.tool_confirmation` for a call that closed first is not echoed either.